**Our forecast call has its own idea of what "yellow" means. Can I get Cowork's renewal scores to use our definitions and keep using them?**

Yes. Create a Claude Cowork project from your renewal folder, the working folder that holds files such as the renewal book export and usage CSV. The project keeps your scoring rubric and your exec-commitment tracker attached. Then drop your team's red/yellow/green definitions into the project. With those definitions in place, the scores in the renewal risk audit match the way your forecast call already talks about risk, which makes for a better draft.